A vulnerability manager at an insurance company is planning the annual rehearsal. Every past drill followed one script: a single critical CVE (a publicly listed vulnerability) with a working exploit lands on a Monday.

Anthropic's Zero Trust for AI agents guide recommends a harder tabletop exercise, the version in which five such incidents hit in the same week. Intake, triage and remediation tracking should scale to match, and the guide warns that a workflow built around a spreadsheet and a weekly meeting will not keep up. It advises planning for an order-of-magnitude increase in finding volume and rehearsing it before it happens. The manager rewrites the drill around five simultaneous incidents to see where the company's tracking process breaks.